**Q: If I paste a Google Doc link into a Claude chat, can it edit the file? And what can it get into?**

With the Google Docs, Sheets, and Slides connectors turned on, yes. These connectors, released in beta on October 6, 2026, let Claude create and edit Google files from the chat. You can paste a link to a Google file, or ask for a new Google doc, sheet, or deck. On supported setups, the file opens in a pane next to your conversation. As for reach, Claude's access through the connectors matches your existing Google sharing permissions.